**Moving my Claude Managed Agents vault code off the SDK and onto a bare HTTP client. What was the SDK adding behind the scenes that I now have to add?**

The beta header, first of all. For `client.beta.vaults.*` calls the SDK automatically sets `anthropic-beta: managed-agents-2026-04-01`, which vault and credential endpoints require. Your client must send it, together with an `anthropic-version` header and an API key:

```
GET /v1/vaults
anthropic-version: 2026-10-21
anthropic-beta: managed-agents-2026-04-01
Authorization: Bearer <key>
```

`2026-10-21` is one example of a version value. The key can go in the `x-api-key` header instead of `Authorization`; the SDK releases that send `2026-10-21` use Bearer. Be careful about making the beta header a global default: memory store endpoints use `agent-memory-2026-07-22` instead, and sending both on a memory store request returns a 400.